After a merger, the head of communications at a logistics firm faces writing material spread across a wiki, shared drives, design files, call recordings and chat channels. He has no time to open each tool and sift through it by hand.

The discover-brand skill in the Brand Voice plugin for Claude Cowork is made for this job. It orchestrates autonomous discovery of brand materials across connected enterprise platforms: Notion, Confluence, Google Drive, Box, Microsoft 365/SharePoint, Figma, Gong, Granola and Slack. The skill works by coordinating a helper called the discover-brand agent. That agent searches the connected platforms, triages the sources it finds, and produces a structured discovery report that includes open questions for the team.